**Q: I'd love to write a script that uploads new virtual backgrounds to our Zoom account and clears out the old ones. Which scopes should I be looking at?**

Two pairs of OAuth scopes apply, one for each action. The partner-built Zoom plugin in Anthropic's knowledge-work-plugins repository includes a granular OAuth scopes reference that names the permission strings for Zoom endpoints, and for virtual background files it lists:

```
Upload virtual background files:
  account:write:virtual_background_files:master
  account:write:virtual_background_files:admin

Delete virtual background files:
  account:delete:virtual_background_files:master
  account:delete:virtual_background_files:admin
```

Uploading uses the `write` scopes and deleting uses the `delete` scopes, each in a `:master` and an `:admin` form.